**Who answers a customer's questions about usage we billed to them?**

*Anthropic charges their organization, so I assumed I could send people to Anthropic when they ask about it.*

Those questions are yours. In Linked billing, the beta feature of Claude Platform OAuth that lets customers pay for your product's Claude usage through their own Claude organization, the app owner supports customers on everything about the app. That covers the Claude usage billed to them.

Anthropic provides these customers with just two things in their Claude Console: the approval page and the Linked platforms page. Every other question about your app lands with you, so give customers a clear way to contact you.